On his first support shift at an events company, Tomás finds three bug reports about the Zoom meeting embedded in the attendee portal. One attendee cannot get in, one sees no high-definition picture, and a developer says her event handlers never run.

The troubleshooting table in the zoom-meeting-sdk-web skill, from the partner-built Zoom plugin in anthropics/knowledge-work-plugins, pairs each of these Zoom Meeting SDK for Web symptoms with a fix.

If the join fails with a signature error, verify signature generation and check the sdkKey format. The skill's examples fetch the signature from a backend.

If there is no HD video, check browser support and enable the headers for SharedArrayBuffer, the browser feature behind 720p/1080p video:

```
Cross-Origin-Opener-Policy: same-origin
Cross-Origin-Embedder-Policy: require-corp
```

If callbacks are not firing, make sure `inMeetingServiceListener` is called after init succeeds.